A ski resort's web developer wants an agent to compile the morning trail report by running scripts on a machine the resort owns. The resort uses Claude Models on Google Cloud (Anthropic managed), and she is searching for a ready-made program to install on that machine.

The fitting feature is a self-hosted sandbox in Claude Managed Agents (beta): Anthropic runs the agent, and an environment worker, a process on her infrastructure, executes its tool calls. The `ant` CLI and the Python, TypeScript, and Go SDKs ship prebuilt workers, but on this platform she doesn't run any of them. She writes the worker herself, and her code calls the Environments Work endpoints directly.

The tooling still has a place. Her own laptop needs the `ant` CLI or the SDK, since that is where she reads queue stats and creates sessions.